An architecture firm swapped out the Amazon S3 bucket behind its staff-only drafting assistant, and no Claude workspace points at the old one anymore. The developer wants Anthropic's use of it ended for good.

With Enterprise Frontier Safeguards (EFS, beta) customer-owned storage, such a bucket shows as **Draining**: unused now, but used by a workspace before. Deleting its storage destination ends Anthropic's use, and the delete can't be undone.

Eligibility depends on the platform. On Claude Platform, an Amazon S3 storage destination can be deleted only when Anthropic's records show that the organization uses Claude for internal tools alone, so a staff-only assistant qualifies only if those records agree. On Claude Platform on AWS, a storage destination that a workspace has ever used can't be deleted. A firm that can't delete should talk to its Anthropic account team before removing Anthropic's access.